Discovering that a worker contacted `api.anthropic.com` and not the organization's self-hosted Claude Managed Agents server calls for a check of what it sent. The `ant` CLI can route a request that way when the terminal lacks `ANTHROPIC_BASE_URL`, even if the `cma-server` profile was passed or activated. When the developer's worker included its credential in such a request, the remedy is to replace that credential, the environment key.